**Infobip Documentation plugin: just the one tool, right?**

Right. The Claude marketplace page for the Infobip Documentation plugin has a Tools heading with a single entry under it, named `explore`. No second tool appears in that list. The plugin as a whole is described as a way to search and browse Infobip docs from Claude, covering product documentation, API guides, setup instructions and release notes, and `explore` is the only tool name the listing gives alongside that description. If you are noting the plugin's tools in your own records, write the name in lowercase, as it is shown at claude.com/marketplace/plugins/infobip-documentation.